If a Claude response pauses halfway through a block and the application continues the turn, that half-finished block is counted in `input_tokens` on the continuing request. More generally, whatever earlier output the model sees on that request is charged as input. This is how the Claude API counts input for Resumable Messages, which is in beta, so a cost estimate for a resumed turn needs to include earlier output on the input side.